The science worksheet template of Anthropic's `k12-lesson-differentiation` skill pulls tasks from `shared` one at a time. Task N is inserted with this block, followed by a workspace block:

```json
{"type": "from_shared", "key": "tN", "label": "N"}
```

Investigation and CER (Claim / Evidence / Reasoning) task text is therefore identical on all three tiers and is never re-typed. At most one scaffold block, beginning "For Task N — ...", sits directly above a task, and only on the Below tier. Add-ons for a single tier, such as the Above tier's "Go further" extension, appear under their own headings.